**A long task that stops without finishing**

Ingrid's market-research tool sends Claude long jobs. Occasionally a response comes back unfinished, with no error. Her workaround throws that response away and starts the job over from the original prompt.

The Claude Messages API signals this case in the `stop_reason` field, which gives the reason a response stopped. The value `"pause_turn"` means that the API paused a long-running turn.

```json
{"role": "assistant", "stop_reason": "pause_turn"}
```

To continue, Ingrid sends the response back as-is in another request to POST `/v1/messages`. "As-is" rules out trimming, summarizing or editing the response before returning it. Her code should therefore branch on `stop_reason`: when it equals `"pause_turn"`, keep the response, send it back unchanged, and check the `stop_reason` of the next response in the same way.